Two settings can collide inside one Claude API request: thinking turned off at the request level, and a message that asks for a different effort level than the one before it. Only one of them needs to go. Taking out the per-message effort change leaves thinking off, while switching to adaptive thinking (no `thinking` parameter, or `{"type": "adaptive"}`) turns thinking on. The sign of this collision is a 400 `invalid_request_error` that begins with `messages.{i}: output_config.effort '{level}' differs from the '{current}' in effect before it`.